**Q: Okay, my plugin's hooks are written and `hooks/hooks.json` is in place. What's left before I can call it done?**

A: Four steps, according to the nine-step workflow in the hook-development skill of Anthropic's plugin-dev toolkit for Claude Code plugins. Step six is to validate the configuration:

```bash
scripts/validate-hook-schema.sh hooks/hooks.json
```

Step seven is to test the hooks with `scripts/test-hook.sh` before deployment. Step eight moves the testing into Claude Code itself:

```bash
claude --debug
```

The ninth and last step is to document the hooks in the plugin README. Both `validate-hook-schema.sh` and `test-hook.sh` are utilities that the skill supplies in its `scripts/` directory.